**Q: No user accounts on my MCP server. Are sequential IDs like 1, 2, 3 okay for the records my tools create?**

Avoid them, because they're easy to guess. When people don't have their own accounts on an MCP (Model Context Protocol) server, anyone who has a handle can use it. A handle is the ID that a tool returns for a new record and that later tools accept to read or change the record.

Take two precautions. First, generate handles that are hard to guess, as Python's `uuid.uuid4()` does:

```python
import uuid

event_id = str(uuid.uuid4())
```

Second, set a time limit on the handles. Put that limit in the description of the tool that returns the handle, so Claude can tell people how long they have.